# Comparison: naming a Claude Code Remote Control session

Remote Control sessions run on your machine and appear in the session list at claude.ai/code. How you set the title depends on the way you start the session in Claude Code.

| Starting point | How to name it |
| - | - |
| Server mode | `claude remote-control --name "My Project"` |
| New interactive CLI session | `claude --remote-control "My Project"` |
| Existing CLI session | `/remote-control My Project` |
| VS Code extension | No name argument is accepted |

**Server mode** uses a flag. When you give no explicit name, the name is generated automatically, with a prefix that defaults to the machine's hostname, for example `myhost-graceful-unicorn`. Either of these commands changes the prefix:

```bash
claude remote-control --remote-control-session-name-prefix buildbox
CLAUDE_REMOTE_CONTROL_SESSION_NAME_PREFIX=buildbox claude remote-control
```

**A new interactive session** takes the name as an optional argument to `--remote-control`, whose short form is `--rc`. Such a session is a normal one in which you type locally, and it is available remotely at the same time.

**An existing session** takes the title as text after `/remote-control` or `/rc`. The conversation history so far carries over into the Remote Control session.

**VS Code** derives the title from your conversation history or your first prompt. To find the session, click the **Remote Control** indicator in the prompt box footer once it connects, or follow the session URL that Claude Code posts in the conversation.